**`onService:error:detail:description:`**

`onService:error:detail:description:` is the error callback that iOS apps are told to implement by the iOS Common Issues page in the contact-center skill of the Zoom plugin for Claude.

```
onService:error:detail:description:
```

It appears as the fix for "Error Callback Signature Drift", a problem whose stated cause is that an app implemented only the deprecated callback signature. Alongside the new implementation, the page advises keeping compatibility wrappers as needed.